Turning on zero data retention (ZDR) for your customers can reach far more Claude traffic on one platform than on another. Expect an entire AWS account to be covered on Amazon Bedrock. An entire subscription can be covered on Microsoft Foundry, and an entire project on Claude Models on Google Cloud (Google managed). The Anthropic-managed version of Claude Models on Google Cloud behaves differently from the Google-managed one: like Claude Platform and Claude Platform on AWS, it applies end-customer ZDR to a workspace.